Eight document reads were enough to push an unmanaged research agent to 335,279 tokens of context, as measured by API usage. The agent still finished its task, because the window held 1M tokens, the capacity offered by Claude Opus 4.6 and Claude Sonnet 4.6. This experiment is the baseline session of the context engineering notebook in the Claude Cookbook, dated March 20, 2026, where "baseline" means that no context management was configured at all.